Content that a CI security scan reads has two stated ways out, a model request and the review, even though the scan is sandboxed. Inside the sandbox, network access, `sudo` and the job's token are all unavailable. The model credential is a special case, in that the scan is able to spend it without possessing it. This is how Anthropic describes the sandbox of the Claude Security GitHub Action.